`lookup_code`, a tool of Claude's ICD-10 connector, retrieves the complete details for one specific code. It is meant for cases where the exact code is already known, such as the ICD-10-CM diagnosis code "E11.65" or the ICD-10-PCS procedure code "0DTJ4ZZ". The result contains the short description, the long description and the HIPAA transaction validity status of that code.